The desktop tool of the computer-use-best-practices demo, in Anthropic's claude-quickstarts repository, can be tried once the macOS Screen Recording and Accessibility permissions are granted. An example task is:

```bash
python -m computer_use "open TextEdit and type hello world"
```

This moves the user's real mouse and keyboard, and the demo's `first-run` skill tells Claude to warn the user of that again when offering it. The demo's README strongly discourages running the agent outside a virtual machine and says to use a disposable macOS VM.